Two quick pulses followed by a pause make an object in an animated GIF read as a beating heart. That rhythm is produced by adjusting the sine wave behind an ordinary smooth pulse, which is `math.sin(t * frequency * 2 * math.pi)` and which drives the object's scale across a range of 0.8 to 1.2 times its base size. Both versions belong to the pulse/heartbeat concept in slack-gif-creator, the Slack GIF skill in Anthropic's anthropics/skills repository.